**Q: I built a router that sends easy turns to a small Claude model and hard turns to a big one, all in the same conversation. I figured the cache and history carry over. What am I missing?**

Two things get lost at a switch. The prompt cache starts over, so the conversation's cached prefix no longer saves you time, and uncached input tokens add to time to first token. Also, for many pairs of Claude models, the thinking produced by the earlier model is dropped.

A better arrangement is to route once, at the start of the conversation, and handle easy and hard turns with per-message effort, which varies how many tokens the model spends between user turns while preserving the cached prefix.